# Troubleshooting: an installed skill is missing from an Agent Skills client

**Symptom.** A user has a skill directory with a `SKILL.md` file, yet the agent doesn't offer the skill, or offers a different one under the same name.

**Start with the diagnostics.** A client that supports Agent Skills should record what went wrong during parsing and validation and surface it through a debug command, a log file or the UI. Cosmetic issues shouldn't block loading, so look for one of the causes below.

**The description is missing or empty.** Even a client that validates leniently skips such a skill and logs the error, because a description is essential for disclosing the skill to the model. Add a `description` to the YAML frontmatter.

**The frontmatter can't be parsed at all.** Completely unparseable YAML also leads to a skip and a logged error. Repair the block between the `---` delimiters.

**A project skill shadows it.** When two skills share a `name`, existing implementations let the project-level skill (relative to the working directory) override the user-level skill (relative to the home directory).

**The project folder isn't trusted.** A client may load project-level skills only after the user marks the folder as trusted. The gate exists because a repository such as a freshly cloned open-source project could otherwise inject instructions into the agent's context unnoticed.

**The agent runs in a sandbox or in the cloud.** User-level and organization-level skills don't exist in that environment. They must be provisioned externally, for example from a cloned configuration repository, from skill URLs or packages entered in the agent's settings, or from skill directories uploaded through a web UI.